An AI agent produces value only once people hand work over to it, and they do so only if they trust it. That view was expressed about the agents built into Qonto's banking and bookkeeping app, whose most complex work runs on Claude. "Users need to trust your agent," the argument goes. "Otherwise they don't delegate, and the value is when they start delegating." The words belong to Sophie Cornay, who is Business Unit Manager of Qonto's AI Lab, and they appear in Anthropic's customer story about the company.